A smartwatch fitness coach shows answers on a tiny screen. Asked for the calories in a banana, Claude Sonnet 5 replies briefly. Asked why a runner's pace has plateaued, it writes several paragraphs that take a long scroll to read.

This variation is expected. Claude Sonnet 5 does not default to a fixed verbosity; it calibrates response length to the complexity of the task. Simple lookups usually get shorter answers, and open-ended analysis usually gets longer ones.

A product that depends on a certain style or verbosity might need its prompts tuned. To make the coach terser, the developer can add a line such as:

```text
Provide concise, focused responses. Skip non-essential context, and keep examples minimal.
```

If a particular kind of verbosity remains, such as over-explaining, further instructions aimed at that habit can be added.